"Can we tell customers it succeeds nine times out of ten?" asks the product manager of a moving-company dispatch tool, pointing at Anthropic's pass rates for Claude Haiku 5.5 on Claude Managed Agents.

The number describes a specific test. Anthropic used an internal set of 79 scripted tasks in eight areas, including memory, multiagent and long-context work. Each task ran five times per model, and the test itself answered every tool call. An attempt passed only if the grader, Claude Sonnet 4.6, grading once, marked every line of the task's checklist as met, so the pass rates depend on that grader.

Under those rules, Claude Haiku 5.5 passed 91% to 93% of attempts in three runs on October 8 and 9, 2026, and Claude Haiku 4.5 passed 63% in one run on October 8. A customer-facing claim needs the dispatch team's own tasks, live tools and checklist.